"Claude Code for Financial Services," an on-demand webinar on claude.com with Boris Cherny, features live demonstrations of Claude Code and the Agent SDK powering real workflows. The webinar page describes a range that runs from SWE (software engineering) agents that accelerate development to compliance and claims agents that automate complex review processes.